**Testing a webhook server that is not yet approved**

Tomás is building his own MCP server, named `webhook`, that sends notifications for Claude to listen for in a Claude Code session. Claude Code calls this a channel, and his is not on the approved allowlist. He wants to try it on his laptop anyway.

For local development, Claude Code offers `--dangerously-load-development-channels`, which enables channels that are absent from the approved allowlist. It accepts two entry forms, `plugin:<name>@<marketplace>` and `server:<name>`:

```bash
claude --dangerously-load-development-channels server:webhook
```

His first attempt was a script that added `-p`, the mode that runs a query and exits, and the channel never loaded. The reason is that this flag prompts for confirmation, so it takes effect in interactive sessions. With `-p`, Claude Code ignores it. Tomás drops `-p`, starts an interactive session, and confirms the prompt.